# The baseline score in code-based grading

The baseline score is the result of running an evaluation once code-based grading, the syntax and format check on code generated through the Claude API, has been implemented. The number is not inherently good or bad. What matters is whether refining the prompt can improve it. Comparing later runs with the baseline gives a quantitative measure of prompt engineering progress, in place of subjective assessment.